A developer maintains the booking assistant for a small chain of dental clinics. One morning the chat window stops answering, and the logs show that every call to the language model comes back as an error, even though nobody has touched the code in months. The app was built on Claude Sonnet 4.

Anthropic's changelog explains it. On June 15, 2026, Anthropic announced that Claude Sonnet 4 and Claude Opus 4 were now retired. All requests to those two models on the Claude API return an error. Retrying the same request will not help, because every call to either model fails.

The fix is in the request itself. Any application still calling Claude Sonnet 4 or Claude Opus 4 needs a different model ID, the string that tells the Claude API which model to use. The developer replaces the old ID and deploys the change.